# Which Claude directory metric answers your question?

After an MCP server is published in the Claude directory, its **Overview** and **Usage** tabs in the developer portal show a health badge, topline numbers, an error breakdown, and usage split by product and by tool. The metrics are in beta. The four topline cards each cover the last 30 days and suit different questions.

**How does my reach compare with other published servers?** Read **Directory rank**. Servers are ordered highest first by the number of distinct Claude accounts that sent any MCP message. Messages like `initialize` and `tools/list` qualify, and so do accounts whose connection attempt never finished authenticating.

**How many accounts actually ran my tools?** Read **Used a tool**, the distinct Claude accounts with at least one `tools/call`. An account that only tried to connect, or connected and browsed the tools, is left out, which makes this a narrower group than the rank uses. The metric was renamed, and its number is usually much smaller than what the old card showed.

**How many tool requests arrived?** Read **Tool calls (30d)**. It counts `tools/call` requests, including retries and those turned away for authentication problems, and it ignores protocol messages. Don't treat it as a user count.

**What share of calls went wrong?** Read **Error rate (30d)**: calls that failed at the request level, such as a 5xx response or a timeout, plus results with `isError: true`. The most common error types appear with it. Authentication rejections sit in the total but are not scored as errors.